Before the `employment-legal` plugin from anthropics/claude-for-legal can apply escalation rules by jurisdiction, it has to learn where the company's employees work and how past terminations were handled. It gathers this by asking for the states and countries with staff and by reading a handbook plus three termination memos, which together feed an escalation table. That setup work belongs to the skill named `cold-start-interview`. Users run it after first installing the plugin, when `[PLACEHOLDER]` markers remain in CLAUDE.md, or later with `--redo` or `--check-integrations`.